A `429` from the Claude Tag API has two possible origins. Your organization may have gone over one of the Claude Tag API rate limits, or, on a request that sets up a channel, Slack may have limited the channel lookup. The handling is identical for both: read the `retry-after` header, pause for that many seconds, and send the request again. The Claude Tag API is a beta feature for Claude Enterprise organizations only.